No code is needed to end one user's lasting link to an app that offers signing in with Claude (beta). An admin in the Claude Console takes the latest **Connection ID** listed for the user's `sub` on the app's **User events** tab and finds the matching row on **Overview**. That tab of events reaches back 28 days, and when no ID turns up, the fallback is asking the user to unlink on claude.ai. Otherwise the row's menu offers **Unlink**, which, once confirmed, ends the sign-in connection irreversibly.